**Capturing the viewport with the Claude browser toolset**

A capture of the browser viewport as it currently stands needs no required arguments in the Claude Messages API browser toolset. The one field that can be supplied is `tab_id`, and it may be omitted or null. The action that takes this capture appears in a tool use block with `toolset_name: "browser"` under the name `screenshot`.

```
BrowserScreenshotInput
  tab_id: optional string or null
```